"Do I need to write a timer that asks the server for fresh data every few seconds?" Mei-Lin asked this while adding a live panel of delivery notices to the email-agent demo from anthropics/claude-agent-sdk-demos.

The demo's UI State and Components System already has a channel for pushing changes. Its frontend is written in React and contains two parts, a Component Renderer and a Component Registry. The frontend connects over WebSocket to the backend's WebSocketHandler, which broadcasts state updates and components.

Two server-to-client messages matter for her panel. One reports changed state, and the other carries a component instance to render:

```typescript
// State updated
{ type: 'ui_state_update', stateId: string, data: any }

// Component instance to render
{ type: 'component_instance', instance: ComponentInstance, sessionId: string }
```

Mei-Lin's part is to add her component to the registry and have an action save the state.